The `tools` configuration of an agent is where Claude Managed Agents (beta) permission policies are set. You supply them when you create the agent, and you can change them later by updating the agent. The C# and Go SDKs spell the field `Tools`. This Python SDK call sets a policy at creation:

```python
agent = client.beta.agents.create(
    name="Coding Assistant",
    model="claude-opus-5-6",
    tools=[
        {
            "type": "agent_toolset_20260401",
            "default_config": {"permission_policy": {"type": "always_ask"}},
        },
    ],
)
```